`platform_federation_issuer_created` is an activity type in the compliance activities feed that the Claude API returns from `GET /v1/compliance/activities`. Its object is named `PlatformFederationIssuerCreated`. The activity records that an OIDC federation issuer was created. Creating an issuer registers an external identity provider, which federation rules can then trust for workload authentication. Among its fields are `federation_issuer_id`, the tagged ID of the new issuer (for example "fdis_..."), `issuer_url`, the URL of the external OIDC identity provider that was registered, and `jwks_source`.